Deciding whether a product needs restocking, and in what quantity, is one of the jobs of StockPilot, an example inventory agent for an outdoor-gear retailer built for Code with Claude 2026, Workshop W5. The rules for that decision are written into a skill file named reorder-policy. Anyone looking for it will find it at `agent-decomposition/.claude/skills/reorder-policy/SKILL.md` inside the GitHub repository `anthropics/cwc-workshops`, published by Anthropic. The repository's README labels these files "Workshop materials. Not maintained and not accepting contributions."